An animation studio's Python script treats the end of its `for event in stream` loop as proof that a render-preparation job is done, then moves on to the next scene. On long jobs it moves on too early, while the agent is still busy.

A self-hosted Claude Managed Agents server can close a session's event stream once 10 minutes pass with no events, whether or not the agent has finished. A plain loop over `client.beta.sessions.events.stream(session_id)` doesn't reconnect by itself. The script should count a turn as over only on `session.status_terminated`, or on `session.status_idle` with a `stop_reason.type` other than `requires_action`. When the stream closes without either, the script needs its own reconnection logic, bearing in mind that a newly opened stream delivers only the events that follow its opening. Meanwhile, `ant beta:sessions connect` shows the session's status.